A "Pause" button is on the mock-up for a summer camp's admin panel. The developer intends it to freeze the packing-list agent's notes over winter and a "Resume" button to bring them back, and he plans to wire the first one to `archive`.

That mapping fails, since archiving a Claude Managed Agents memory store (public beta) is permanent: no unarchive exists. A memory store is a collection of small text files, called memories, that persists across sessions. Once archived, it can't be attached to new sessions, the store itself can't be updated, and its memories can't be created or updated. Sessions that already have it attached keep the attachment, but the store rejects their new memory writes.

To stop an agent from changing notes without retiring them, he can leave the store active and attach it to new sessions with `"access": "read_only"`.